**The Claude Opus line: 5, 5.5, and 5.6 after a model switch**

Claude Opus 5.6 reads the thinking blocks (reasoning returned on earlier turns) that Claude Opus 5.5 and Claude Opus 5 produced, and Claude Opus 5.5 reads those from Claude Opus 5. The relationship runs one way. Opus 5.5 can't use blocks written by Opus 5.6, and Opus 5 can't use blocks from either Opus 5.5 or Opus 5.6. When the destination can't read a block, the API drops it for that request without an error, and the model answers without that reasoning.